`client.messages.with_raw_response.create(...)` makes a Messages API call in the Anthropic Python SDK and hands back the raw HTTP response, which exposes headers and other metadata. The `.with_raw_response` property exists on resources such as `messages` and on the client itself. From the result, `response.headers.get("request-id")` reads a header, and `response.parse()` produces the object that `messages.create()` would have returned.

```python
response = client.messages.with_raw_response.create(
    max_tokens=1024,
    messages=[{"role": "user", "content": "Hello, Claude"}],
    model="claude-opus-5-6",
)

print(response.headers.get("request-id"))
message = response.parse()
print(message.content)
```